McAfee, as listed in the Claude marketplace, works on content that users share with it. The listing names four kinds of suspicious material: emails, texts, social messages and links. In return, according to the listing, users receive instant analysis, clear explanations of the risk involved, and guidance on what to do next.